A finance lead at a logistics startup on a Claude Team plan hears that the engineers want Claude to check their GitHub pull requests. She asks whether this will eat into the usage the plan already includes, and why a single flat number is hard to get from the engineers.

Code Review for Claude Code, the feature that posts findings as inline comments on pull requests, is billed separately through usage credits. It doesn't count against the plan's included usage. There is no flat price per review because cost scales with the size and complexity of the pull request. Reviews complete in 20 minutes on average, which the engineers can plan around when waiting to merge. Code Review is available on Team and Enterprise plans, but not for organizations with zero data retention enabled.